The BioRender connector, listed in the Claude marketplace for searching BioRender and generating scientific figures, shows its results and previews directly in the Claude conversation. Each item it returns also carries a link back to BioRender. Following that link lets the user open the item and continue editing it in BioRender itself.